`isset($seenEventIds[$event->id])` is the check that filters repeats when PHP code reconnects to a Claude Managed Agents session. `$seenEventIds` is first filled from the session's listed history, one key per event ID. During the live loop, an event that passes the `isset` test is skipped, and any other event has its ID recorded before it is handled. Below, `$stream` is the session event stream, opened with `streamStream()` before the history was listed.

```php
$seenEventIds = [];
foreach ($client->beta->sessions->events->list($session->id)->pagingEachItem() as $event) {
    $seenEventIds[$event->id] = true;
}

foreach ($stream as $event) {
    if (isset($seenEventIds[$event->id])) {
        continue;
    }
    $seenEventIds[$event->id] = true;
    // handle the new event
}
```